A 23% increase in closed deals is the result that Anthropic reports for sales reps who practiced at least three roleplay scenarios each week. The same customer case study gives a 40% faster ramp time for newly hired salespeople. Both numbers are stated across customer organizations, not for one company, and both describe Yoodli, the learning platform where reps rehearse conversations against AI personas powered by Claude.